At month end, Priya has nine clients whose books she handles as a freelance accountant. Her list is the same for each of them: sort the transactions, make the books agree, enter adjustments and send a report. She wants to know whether a connection from Claude could cover that routine for every client and not only one company.

According to the Kick plugin's listing in the Claude marketplace, it can. The listing says that connecting to Kick lets users categorize their transactions, reconcile their books, post journal entries and run custom reports, and it says this applies "across all your businesses or clients." That wording fits an accountant with many clients as well as an owner with several businesses. Priya would add the plugin from claude.com/marketplace/plugins/kick-co with the "Add to Claude" button.